**Checking eligibility before automating Claude Tag domain entries**

A team that wants code to maintain the allow and block entries of a Claude Tag Bundle should first confirm that it belongs to a Claude Enterprise organization, since no other kind has access. It should also plan for beta status. The feature is the domain management part of the Claude Tag API, and the beta header value that goes with it is `experimental-claude-tag-2026-10-21`.